**The Home tab model selector in Claude Tag**

The **Home** tab of the Claude app in Slack contains a model selector for one-to-one direct messages, provided model selection is enabled for the organization. Direct message conversations that the user starts with Claude afterward run on the chosen model. Conversations already underway are not touched by the selector, so changing one of them means asking Claude to switch within it. The selector is part of Claude Tag, on Team and Enterprise plans.